A 400 error on an attempt to start a tool-free session in Claude Managed Agents (beta) can come from skills that the session still has. Skills need the `read` tool to work, so the platform won't remove all tools while the session's effective `skills` list contains anything, including skills inherited from the agent. With that list empty, the removal is allowed, using either `null` or an empty array. The field involved is `tools` in the `agent_with_overrides` object passed as `agent` at session creation.